Subagents, the specialized assistants in Claude Code and the Claude Agent SDK, suit four purposes according to Anthropic's "Skills explained" guide of March 5, 2026. Task specialization covers code review, test generation and security audits. Context management keeps the main conversation focused while specialized work is offloaded. Parallel processing lets multiple subagents work on different aspects simultaneously. Tool restriction limits specific subagents to safe operations, such as read-only access.